**Q: A colleague told me Enterprise Frontier Safeguards is generally available on Google Cloud and that Anthropic hosts whatever gets retained. True?**

Neither part is right. Enterprise Frontier Safeguards (EFS) on Claude models on Google Cloud (Google managed) is in beta. Google Cloud's word for that stage is Preview, so both labels describe the same status.

As for storage, look in your own Google Cloud project. If you're a platform, meaning a company that serves Claude from a Google Cloud project to its own customers (called end customers), the prompts and responses that are retained under EFS are stored in a Cloud Storage bucket in a project that belongs to you. You create that bucket yourself during setup.